A dashboard at a pharmacy-training vendor starts a 24-hour countdown the moment each bulk job finishes, and an operator continues unfinished modules the next morning. Some continuations are already too late, although the countdown shows time left.

The countdown starts from the wrong event. With Resumable Messages (beta header `resumption-2026-10-08`) in the Claude API's Message Batches, a paused request returns a resumption token whose 24-hour lifetime begins when that individual response completes. The end of the batch doesn't set the clock, so a token can expire soon after the batch ends.

The vendor should submit the follow-up batch as soon as results are in, with each `claude-opus-5-6` request carrying its token:

```json
"resumption": { "type": "enabled", "token": "Er0BCkYIBxgC..." }
```

The token only has to be valid at the moment the new batch is created.